The legal team at a retail chain takes a firmer line on some clauses than most companies do, and its contracts manager worries that an automated review will grade suppliers' terms against whatever is typical. The vendor-agreement-review skill in Anthropic's commercial-legal plugin (repository anthropics/claude-for-legal) addresses this by telling Claude to read the team's practice profile before reading the contract. The profile is this file:

```
~/.claude/plugins/config/claude-for-legal/commercial-legal/CLAUDE.md
```

The skill treats the playbook in that file as the source of truth. It supplies the team's standard positions ("not market standard — *their* standard"), the fallbacks the team has accepted before, what it never accepts, who approves what, and the one deal-breaker to check first. The chain's stricter positions govern the review as long as they are recorded there.